`OfBashTool20250124` is the field of `anthropic.ToolUnionParam` that declares the Claude API's bash tool in the Go SDK. It takes a pointer to an empty `anthropic.ToolBash20250124Param`:

```go
anthropic.ToolUnionParam{OfBashTool20250124: &anthropic.ToolBash20250124Param{}}
```

The PHP SDK declares the same Anthropic-defined tool with a new `\Anthropic\Messages\ToolBash20250124` object in the `tools` list:

```php
tools: [new \Anthropic\Messages\ToolBash20250124()]
```

Neither declaration includes an input schema, because the schema for `bash_20250124` is built into the model.